Most repeat CI test failures trace to the same three causes, according to the example test-failures reference in Anthropic's On-Call Kit, a file labeled as fictional content to be replaced. On those grounds, an investigator should look at earlier entries before building a theory. The place to look is `lessons.md`, under the tag `#test-failures`, and the instruction appears in the reference's Known causes section.